The routing tree in the example ONCALL.md of Anthropic's oncall-kit maps each failure class to an owner. In the fictional web shop, card-declines goes to @risk-eng, webhook-lag and checkout-latency go to @payments-core, and anything company-blocking goes to @eng-escalation. Conflicts were resolved in the Interview phase in favor of who actually responds: CODEOWNERS said @payments-core for card-declines, but threads showed @risk-eng responding, so @risk-eng became the owner.